An IT administrator at an architecture firm, Tom, notices that staff are building small tools in Claude that reach into Asana and Slack and passing them around. He has been messaging people one at a time about it and would rather have a single control for the whole company.

These tools are Claude artifacts, and artifacts can connect to the apps a person has connected to Claude. Everyone connects their own apps, except with live sharing, which shows results from the connection of the editor who shared the artifact.

On Team and Enterprise plans, an owner has an off switch in this area that applies to the whole organization. Because the control belongs to owners, Tom needs to be an owner or ask one. The Artifacts admin guide for Team and Enterprise plans covers the switch, so that guide is the place to learn more before changing it.